A power loss or VM preemption stops a Claude Code self-hosted runner before it can run its end-of-session script. That script, the `post-session` lifecycle hook, runs on the runner when a session that spawned a child process ends, and an abrupt termination prevents it from firing. Work that must survive such an event needs snapshots taken periodically from within the session. In self-hosted environments (public beta, Team and Enterprise plans), the tool for that is a Claude Code `PostToolUse` hook.